Preserved thinking on the Claude Messages API has a field, `block_binding`, that can't be combined with thinking off. Thinking block clearing has the same conflict. A request that uses either one while `thinking.type` holds an off value returns a 400 error. The off values are `"disabled"`, accepted by models such as Claude Haiku 5.5, and `"between_tools"`, accepted by Claude Sonnet 5.5, both at `high` effort or lower on those two models.